**History errors when nobody edited a message**

A warehouse inventory assistant keeps long conversations with shift managers. On Claude Sonnet 5.6, some Messages API requests return a "bound to a different conversation" 400 error, although the developer never rewrites messages.

The error comes from a Claude API check: when a thinking block is sent back, the system prompt, tools and messages before it must be unchanged. On Claude Sonnet 5.6, failing the check returns the error by default. Two less obvious things can fail it. One is leaving an empty thinking block out of the history. The other is a change in an MCP server's tool list.

She discovers that her storage code discards empty blocks, so she keeps empty thinking blocks in the history. Her migration from Claude Sonnet 5.5 also includes fixes that change the request's tools. She applies those in new conversations only, leaving ongoing ones on their existing tools.